`guest_policy` calls for two checks when Claude Tag (beta API, Claude Enterprise organizations only) is managed with Terraform. The first is its form: the API represents it as an object, while Terraform uses a different form, which the Terraform Registry docs for `anthropics/anthropic` show. The second is its presence: an apply clears it if `settings` leaves it out. When the stored policy is `restrict`, clearing it can let Claude answer while a Slack guest is in the channel.